**Another team might enroll our AWS Organization in Enterprise Frontier Safeguards someday. How do I stop our EFS platform account on Amazon Bedrock from picking that up?**

Explicitly opt the account out of both Enterprise Frontier Safeguards (EFS) and Enterprise Data Controls. This is a standard step for platforms, which keep EFS on per end-customer project and off for the account:

```bash
aws bedrock put-trusted-access-program-account-enrollment \
  --program-identifier anthropic-efs \
  --opt-in disabled \
  --region us-east-1

aws bedrock put-trusted-access-program-account-enrollment \
  --program-identifier anthropic-edc \
  --opt-in disabled \
  --region us-east-1
```

The `anthropic-efs` call covers EFS, and `anthropic-edc` covers Enterprise Data Controls. With both disabled, the account doesn't inherit them if the Organization enrolls. Avoid running these on an account with zero data retention, which could end as a result.